# Postmortem: a strict cookie and a Claude sign-in that never finished

*A fictional staging incident with Sign in with Claude, a Beta Service whose endpoints, parameters, and behavior can change during the beta.*

**Symptom.** Testers clicked the Claude sign-in button, approved the app, came back to the site, and landed on an error page.

**What worked.** Step 1 behaved correctly. On every click, the back end generated a new random `state`, `nonce`, and Proof Key for Code Exchange (PKCE) code verifier, saved them with the browser session, and replied with a 302 to `https://auth.claude.com/oauth/authorize` followed by a query string. After approval, `auth.claude.com` redirected the browser back with the code, `state`, and `iss` (the sign-in's issuer), and the browser delivered that callback to the back end.

**What failed.** Step 2 checks `state` and `iss` before Step 3 may send the code onward. The stored `state` was tied to the site's main session cookie, which was marked `Strict`. The cookie that links a browser to its stored values has to arrive on the redirect from `auth.claude.com`, and for that it needs `SameSite=Lax`. The back end had no stored `state` to compare, so it stopped.

**Fix.** The team added a separate cookie with `SameSite=Lax` for the three sign-in values. The main session cookie kept its `Strict` setting.

**Why every tester was affected.** The flow has three participants: the browser, the back end, and `auth.claude.com`. The back end goes through all five steps on each click, starting with the redirect that carries a code challenge and ending with creating or linking the account. No attempt could bypass the broken check at Step 2.